**`stop_grace_period` in the MCP tunnel Compose file**

`stop_grace_period` is set on both `mcp-proxy` and `tunnel-client` in the reference Docker Compose stack for a Claude Enterprise MCP tunnel, and each value exceeds a timeout in that service's config. The proxy's 35s is longer than `shutdown_timeout` (30s in the reference config), and the client's 70s is longer than `drain_timeout` (60s). Both services also use `restart: unless-stopped`. The relevant lines are:

```yaml
  mcp-proxy:
    restart: unless-stopped
    stop_grace_period: 35s

  tunnel-client:
    restart: unless-stopped
    stop_grace_period: 70s
```